**Timeline: Cursor and the Claude Sonnet models, as told by Michael Truell**

Cursor is an AI coding platform. Co-founder Michael Truell gave the following sequence in a customer Q&A with Anthropic.

**End of 2022.** The team started working on Cursor. Truell summarized the founding premise as a bet that "eventually all of software was going to flow through models."

**Early period.** Cursor ran on other models by default. Truell called the team of that time "very scrappy."

**Claude Sonnet 3.5.** A couple of team members studied the models on the market in depth. They used three methods: offline evals, internal dogfooding (the team using the models itself) and A/B tests. By Truell's account they came back surprised, because Sonnet 3.5 was a big jump, and Cursor moved quickly on it. He dated a multi-year run of improvements, one with each model since, to that decision.

**Sonnet 3.7, then Sonnet 4.** Truell grouped these two with Sonnet 3.5 as big step-ups. The gains he listed were in intelligence, in the UX of the model, in its personality and in its ability to write clean code. Above all of those he ranked the ability to take action and take on whole tasks instead of just answering queries.

**The two years before the interview.** Headcount rose from 15 people in a room to 700, and Truell said the company served over 60% of the Fortune 500. He placed that growth in a wider pattern, saying a whole new set of companies with "different business physics" had been made possible.